**Which Excel functions Anthropic's xlsx skill lets Claude write**

Anthropic's xlsx skill (`skills/xlsx/SKILL.md` in the anthropics/skills GitHub repository) has Claude write formulas with the Python library openpyxl and then recalculate them with LibreOffice through a script called `recalc.py`. LibreOffice implements fewer functions than Excel, and a formula it cannot evaluate has no value until Excel opens the file. The skill therefore sorts functions into three groups.

The first group is preferred: Excel-2007-era functions such as `SUMIFS`, `INDEX`, `MATCH`, `IFERROR` and `SUMPRODUCT`. These need no prefix.

The second group holds six post-2007 functions that work only when written with an `_xlfn.` prefix: `_xlfn.TEXTJOIN`, `_xlfn.CONCAT`, `_xlfn.IFS`, `_xlfn.SWITCH`, `_xlfn.MAXIFS` and `_xlfn.MINIFS`. Excel stores post-2007 names in prefixed form and hides the prefix in its interface, while openpyxl copies a formula into the XML verbatim. Each of the six yields `#NAME?` if written bare.

The third group is forbidden: `XLOOKUP`, `XMATCH`, `SORT`, `FILTER`, `UNIQUE` and `SEQUENCE`. The runtime's LibreOffice cannot evaluate them, and a LibreOffice that can do so fills only the top-left cell of the result, because a file written by openpyxl has no spill metadata. Lookups go through `INDEX`/`MATCH` instead, and sorting, filtering and de-duplicating happen in Python before the cells are written.

Picking a permitted function does not guarantee that every syntax slip is caught. According to the skill, a missing `)` is reported as `unbalanced brackets`, but a call with too few arguments, such as `=ROUND(A1)`, is not reported. LibreOffice returns a value for it, and Excel may offer to repair the file.